**Q: I thought the only way to get a claude.ai chat into the Claude Desktop Code tab was to move it, which archives it. I'm still using that chat, so am I stuck?**

No, you can add the chat without moving it. In a local session, one that runs on your own machine, type `@` in the prompt box and pick the chat. The original chat stays where it is, unlike with **Move to Claude Code**, which opens a new session and archives the chat.

Adding with `@` is rolling out gradually, so it may not have reached you yet. Claude Code saves a copy of the added chat on your computer, which later sessions can read.